Examples are the most effective means of improving a Claude ticket classifier's performance, yet a single prompt has trouble carrying them in two situations. First, the number of examples required expands as the number of classes grows, potentially making the prompt unwieldy. Second, when support requests are highly variable, including enough examples in one prompt can be hard. A classifier hierarchy is an option for the first situation, and similarity search over a vector database is an option for the second.